An esports tournament platform posts match recaps from a Go backend. Its developer began writing a helper that reads AWS keys and passes them around, just to reach Claude Opus 4.6 on Amazon Bedrock.

Anthropic's Go SDK makes the helper unnecessary. The `bedrock.WithLoadDefaultConfig` option produces a Bedrock client that uses the default AWS credential provider chain. Send with `client.Messages.New` and read the reply from `message.Content`.

```go
import (
	"context"
	"fmt"

	"github.com/anthropics/anthropic-sdk-go"
	"github.com/anthropics/anthropic-sdk-go/bedrock"
)
// ...
	client := anthropic.NewClient(
		bedrock.WithLoadDefaultConfig(context.Background()),
	)

	message, err := client.Messages.New(context.Background(), anthropic.MessageNewParams{
		Model:     "global.anthropic.claude-opus-4-6-v1",
		MaxTokens: 256,
		Messages: []anthropic.MessageParam{
			anthropic.NewUserMessage(anthropic.NewTextBlock("Hello, world")),
		},
	})
	if err != nil {
		panic(err)
	}
	fmt.Println(message.Content)
```

Claude Opus 4.6, like other models numbered 4.6 or lower, doesn't support API version `2026-10-21` on Bedrock, which the latest SDK sends by default. A 400 error can result, so pin the last major SDK version before that API version.